**No risk detection in my self-hosted Managed Agents console. Version problem or config problem?**

It can be either, so check both.

For the version, your release may not include risk detection. Upgrade the server to a release that does.

For the config, look at `risk_detection.serve` in the settings file. When it's `false`, remove the setting from the file and apply the change.

Docker Compose deployments have one more place to look. If `.env` sets `CMA_RISK_DETECTION__SERVE`, delete that line and then follow the Docker Compose restart step. Search the server log before any restart, using `docker compose logs migrate cma-server`.